On Bedrock Mantle, Agent Platform or Foundry, a Claude Code session in the terminal or VS Code may open in auto mode even though nobody chose it. Version 2.1.332, released November 25, 2026, made this the starting mode for sessions moved to Sonnet 5 or Sonnet 5.5 when no mode is set. To stop the behavior, give the value `"disable"` to the setting `disableAutoMode`.